**Briefing: Tracking Numbers and Delivery Questions in Order Management for Etsy**

*What it is.* Order Management for Etsy is a Claude marketplace plugin for running Etsy orders through chat. Besides tracking and delivery replies, its listing says it helps a seller see what to ship first, make a packing list and check personalization before an item is made. It comes with a connector called Makebox, whose address is mcp.makebox.ai.

*Adding tracking.* The skill named add-tracking, one of the plugin's named tasks, does two things: it adds tracking numbers to Etsy orders, or it marks orders as shipped. Three situations call for it. A seller may paste tracking numbers, may have an export from a carrier, or may ask to complete or close orders.

*Seller approval.* The listing states this control twice. The description of add-tracking says that it acts after the seller checks each match, and the plugin's summary says that the seller approves every tracking number before it is sent.

*Answering buyers.* A separate skill, where-is-my-order, handles messages from Etsy buyers. It answers a buyer who wants to know where the order is, when it ships or whether it is lost, and it bases the answer on the real order status. The listing suggests it when a seller receives a delivery question or wants a reply about a late parcel.